The `video-sdk/windows` skill in the partner-built Zoom plugin for Claude links to an 8-pattern guide on C++/CLI wrappers, which bring a native C++ library into .NET. The guide is framed for any native library, not only the Zoom Video SDK for Windows. The skill names these patterns: `void*`, `gcroot<T^>`, Finalizer, Strings, Arrays, Threading and LockBits. The full guide is in `examples/dotnet-winforms/README.md`.